Sending a message from Python to a Claude Opus 5.6 deployment in Microsoft Foundry with an API key takes three values: the key, your resource name and the deployment name. The code reads the key from an environment variable. Swap `example-resource` for your resource, and replace `claude-opus-5-6` if your deployment has a custom name.

```python
import os
from anthropic import AnthropicFoundry

key = os.environ.get("ANTHROPIC_FOUNDRY_API_KEY")
client = AnthropicFoundry(api_key=key, resource="example-resource")

reply = client.messages.create(
    model="claude-opus-5-6",
    max_tokens=1024,
    messages=[{"role": "user", "content": "Hello!"}],
)
print(reply.content)
```

The class handling the connection is `AnthropicFoundry`, imported from the `anthropic` package.